"The session's organization" means the Claude organization that runs a Claude Managed Agents (beta) session, including all of its workspaces. The term matters for cloud sandboxes with `limited` networking, where the Claude API rejects some calls depending on what they do and which organization owns the API key. A key from any workspace of that organization is a key from the session's organization. Some calls still fail with such a key, such as deleting a memory store.